A small team runs a travel-booking assistant built on Claude. It makes ordinary model calls, runs tools that look up flights, and hands longer itinerary work to an agent session. When something goes wrong, the engineers search through print statements, while the rest of their services already report into a monitoring dashboard that everyone checks each morning.

OpenTelemetry (OTel) tracing on Claude Platform fits this gap. Both the Claude API and the Anthropic SDK can produce traces for Messages API requests, tool uses, and Managed Agents sessions, which matches the three kinds of work the assistant does. A trace is the full record of one request through a system. The team views these traces in the observability platform it already has. To begin, it sets up SDK tracing in code, API tracing through the Claude Console or the Admin API, or both.